A finance manager at a regional furniture distributor spends the first days of every month on the same three jobs. She books expenses that have been incurred but not yet invoiced, shows how each balance moved from last month, and explains to leadership why certain numbers changed. She wants to know whether Claude has a ready-made package for this work.

The Claude marketplace on claude.com lists a plugin called Month End Closer, at claude.com/marketplace/plugins/month-end-closer. Its tagline names her three jobs: "Accruals, roll-forwards, variance commentary". Accruals are the period-end entries, roll-forwards trace an account from its beginning balance to its ending balance, and variance commentary explains the changes. The listing has an "Add to Claude" button for adding the plugin.